**No cold-restart wait when opening a session after an update**

Opening a background agent session just after Claude Code had updated used to mean waiting for a cold restart. That delay was removed by having the sessions pick up the new version in the background. The release responsible was Claude Code 2.1.163, dated June 4, 2026, and the change applied to background agent sessions.